**"Count, best one-line quote, which accounts"**

These three items are what a Claude Cowork prompt for call themes should request for every theme found in a folder of transcripts. Asking for them turns each theme into evidence. Product and marketing can then size the theme and hear it in the customer's own words. The practice behind it is to ask for the evidence behind each finding.